An engineering manager, Fatima, is estimating a project that puts Zoom meetings inside her company's Windows logistics dashboard with a home-grown layout. A developer has pencilled in three weeks for painting video frames onto the screen, and she questions whether that task exists.

It doesn't. In Custom UI mode of the Zoom Meeting SDK for Windows, in which the app creates its own meeting window, the app does zero video rendering. The Zoom plugin's Custom UI architecture page spells out what is unnecessary: no `WM_PAINT` handling, no GDI calls and no `BitBlt`.

The reason is that the SDK handles 100% of video drawing internally, rendering with Direct3D into a child window that it creates inside the app's window. Fatima's team remains responsible for layout, window management and UI elements, so those tasks belong in the estimate and frame painting does not.